**Rotate token invalidates the old tunnel token at once**

**Rotate token**, on a tunnel's detail page in the Claude Console, invalidates the current token immediately. For a Claude Platform MCP tunnel (research preview) deployed by Helm without programmatic access, this opens a gap that lasts until the `mcp-tunnel-token` Secret is updated and the rollout completes. During that gap, any pod that restarts with the old token, whether from eviction, node drain or OOM, cannot reconnect. Update the Secret promptly. Stricter availability requirements call for programmatic access, where the chart authenticates through Workload Identity Federation and handles rotation atomically.